**`cited_text` is copied from the document**

`cited_text` is the field of a Claude API citation that holds the quote. The API copies it straight from your document, so it is always real text from that document. This guarantee doesn't extend to the words Claude writes next to the quote, which can still get the document wrong. Readers should compare the two. If Claude says "You can return an opened blender within 30 days" while `cited_text` reads "Opened blenders can be returned within 15 days," the error is in Claude's wording.